The parameters `temperature`, `top_p` and `top_k`, known as sampling parameters, share one piece of guidance on Claude Fable 5.2 (`claude-fable-5-2`): omit them. The advice applies to all three and means leaving the fields out of the request entirely. Some values of these parameters return a 400 error on this model. A developer who wants to know exactly which ones can find them in the Sampling parameters documentation for Claude Platform.